**Skill, built-in toolset and custom tools compared: the Cooking with Claude SRE agent**

The incident response agent in Anthropic's webinar "Cooking with Claude: Building an SRE Incident Response Agent" is built with Claude Managed Agents. SRE is short for site reliability engineering. Three ingredients shape what the agent knows and what it can do, and they come from different places.

| Ingredient | How it reaches the agent | Role in the webinar's build |
|---|---|---|
| Skill | It is uploaded, then attached to the Claude Managed Agent. | It teaches the agent the runbook conventions of the team. |
| Built-in toolset | It is built into Claude Managed Agents. | It is mixed with the custom tools. |
| Custom tools | They are handled by the developer's own application. | They let the agent open a pull request (PR) and hold that action for a human's final call. |

The Skill and the custom tools answer separate needs. A runbook records how a team carries out its operational procedures, so the Skill supplies knowledge of local conventions. The custom tools supply an action, opening a PR, together with the human check on it.

The two kinds of tools are not presented as alternatives. The webinar teaches how to combine the built-in toolset with custom tools in one agent, and the distinguishing mark of a custom tool is that the developer's application handles it. Among the session's learning goals is gating a destructive action behind human approval. With all three ingredients in place, the agent has full observability in the Console, where the whole session trace can be read.